Memories in Claude Managed Agents, meaning what an agent keeps from one session for use in the next, are stored as files. Anthropic's changelog entry of April 23, 2026, which announced memory in public beta, names three things this storage format allows: developers can export the memories, manage them through the API, and decide what an agent keeps.